**Which of my safeguards survive when the Claude browser agent moves to a hosted browser service, and which ones do I lose?**

With the browser toolset (beta, Claude Python and TypeScript SDKs), three checks keep running in your process for any remote browser: the URL policy, request interception, and the `confirm` approval callable. Remote covers a browser in another container, one reached at a DevTools URL, and one from a hosted service.

A hosted browser costs you control of the network and the host. The provider decides egress (outbound connections) and host isolation, and your own egress policy has no effect there. That leaves the driver's request hook as your only check on the browser's requests. Find out what the hosted browser's network can reach.